**Five Misreadings of Benchmarks for Claude Ticket Routing**

Benchmarks for routing support tickets with Claude come with conditions that are easy to drop.

**"Rerouting and escalation are the same number."** The rerouting rate counts tickets reassigned after initial routing. The escalation rate counts tickets moved to higher tiers of support. A low rerouting rate suggests accurate initial routing, and a low escalation rate often indicates it, but the targets differ. Aim below 10 percent for rerouting (top systems reach 5 percent or less) and below 20 percent for escalation (best-in-class systems reach 10 percent or less).

**"Every ticket must close within 24 hours."** Average handling time is the time to resolve a ticket from start to finish, and efficient routing can reduce it significantly. The under-24-hours aim that many organizations hold applies to non-critical issues, and benchmarks vary widely by industry and complexity.

**"Deflection measures the classifier."** The self-service deflection rate covers potential tickets resolved through self-service before they enter the routing system, so a higher rate indicates effective pre-routing triage. Aim for 20–30 percent; top performers achieve 40 percent or higher.

**"There is a standard cost per ticket."** Cost per ticket is the average cost to resolve each ticket, and its benchmarks vary widely. The common goal is relative: a 10–15 percent reduction after an improved routing system is implemented. Efficient routing should help lower it over time.

**"Prompt efficiency is for every project."** It applies where minimizing token count is crucial. In that situation, measure accuracy with varying amounts of context, and aim for at least 90 percent with just the ticket title and a brief description.